To see usage per member, per day, or split along more than one dimension at once, a Claude for Government tenant administrator needs a date range of up to 31 days on the tenant admin portal's beta **Analytics** page. Within that limit, **Member** can be picked as a grouping, groupings can be combined, and **Each row covers** can be set to **Per day**. For longer ranges, the breakdown is by **Organization**, **Product**, or **Model**. The groupings are chosen under **Group by**.